**Q: Shape of the `get_forecast` structured result in the Ruby MCP weather server?**

It is an object with three required properties: `latitude` and `longitude`, both numbers, and `periods`, an array of forecast periods ordered soonest first. The tool's `output_schema`, the Ruby MCP SDK declaration that tells Model Context Protocol (MCP) clients what data to expect, defines each period like this:

```ruby
items: {
  type: "object",
  properties: {
    name: { type: "string" },
    temperature: { type: "integer" },
    temperature_unit: { type: "string" },
    wind_speed: { type: "string" },
    wind_direction: { type: "string" },
    detailed_forecast: { type: "string" }
  },
  required: ["name", "temperature", "temperature_unit", "wind_speed", "wind_direction", "detailed_forecast"]
}
```

All six period fields are required. Only `temperature` is numeric, and it is an integer; `wind_speed` is a string. Error results from the tool are exempt from validation against this schema.